A furniture retailer changed its name and tone last year, and its content editor worries that the old decks still sitting in an "Archive" folder will pull new copy back toward the previous voice.

Tribe AI's Brand Voice plugin for Claude Cowork guards against this with the STALE category in its discover-brand source ranking. STALE sources are outdated content superseded by newer versions. They get a trust weight of 0.1, with the instruction "flag for review, do not rely on". The signals are an older version when a newer one exists, pre-rebrand materials after a rebrand, documents explicitly marked as deprecated, and content more than 2 years old without updates. "Brand Guidelines v1.0" when v3.2 exists is one example; documents in an "Archive" or "Deprecated" folder are another. Her pre-rebrand decks match these signals.